**When the research server is missing**

There is no alternative route for protocol research if the MCP server it depends on is unavailable. The problem surfaces during Step 1, and the user is shown an error message that explains how to install the server. After installation, another attempt is allowed. This handling of an unavailable MCP server, with no fallback, belongs to the clinical-trial-protocol skill, which generates device and drug trial protocols and is published in Anthropic's anthropics/healthcare GitHub repository.